**Reference card: Claude in clinical, regulatory and GxP work**

Anthropic's Claude for Life Science Teams page describes three use cases that touch regulation. They differ in what Claude consults and what it produces.

**Clinical trial protocols**
- *Consults:* FDA guidances and comparable trials on ClinicalTrials.gov.
- *Produces:* structured protocol drafts with built-in regulatory cross-referencing.
- *Next step:* Anthropic describes the drafts as ready for review with biostatisticians and regulatory affairs.

**Regulatory affairs**
- *Works from:* clinical and preclinical data.
- *Produces:* structured submissions, automatically cross-referenced against FDA guidance.
- *Check:* Anthropic says Claude flags gaps in the regulatory package before anything ships.

**Scientific software with Claude Code**
- *Setting:* legacy scientific codebases and GxP-regulated environments, where GxP refers to "good practice" quality rules.
- *Produces:* robust code for those environments. Anthropic also says Claude Code accelerates bioinformatics pipelines and validates scientific software under GxP requirements.
- *Check:* Claude helps engineers catch compliance issues in pull request (PR) reviews before they ship.

**An outside view**
PwC's statement on the same page addresses these functions from an organizational angle. The firm says it combines its sector insight with Claude's agentic intelligence in order to reimagine how clinical, regulatory and commercial teams operate. It states its position this way: "At PwC, we believe responsible AI isn't just a technology opportunity—it's a trust imperative."